Reading a role's permissions through the Anthropic Terraform provider (public beta) retrieves every item unless a cap is given. A value of 0 is no cap at all: it has the same effect as omitting the setting. To limit how many items come back from the `anthropic_beta_rbac_role_permissions` data source, set its optional Number argument, `max_items`. The block below still fetches everything.

```hcl
data "anthropic_beta_rbac_role_permissions" "all" {
  rbac_role_id = var.role_id
  max_items    = 0
}
```